Rewriting the system prompt or switching top-level `effort` in the middle of a Claude API conversation invalidates the prompt cache. The same intent can often be delivered inside `messages`, which leaves the cached content usable. New instructions travel as a mid-conversation system message, and a different effort level travels as per-message effort, which is in beta. Not every Claude model supports each of these forms, and support should be checked separately for both.